**Troubleshooting checklist: Get Deployment on AWS and Google Cloud**

When a request for a deployment in the Claude Managed Agents beta doesn't return what you expect on a cloud platform, compare it with the reference command for that platform. A deployment is a configured instance of an agent.

**First, check the ID.** The last path segment is `deployment_id`, a string that uniquely identifies the deployment, such as `depl_011CZkZcDH3vPqd7xnEfwTai`. An agent ID (`agent_...`) or an environment ID (`env_...`) identifies something else.

**On Claude Platform on AWS,** the reference command is:

```bash
curl https://aws-external-anthropic.$AWS_REGION.api.aws/v1/deployments/$DEPLOYMENT_ID \
    -H 'anthropic-version: 2026-10-21' \
    -H 'anthropic-beta: managed-agents-2026-04-01' \
    --aws-sigv4 "aws:amz:$AWS_REGION:aws-external-anthropic" \
    --user "$AWS_ACCESS_KEY_ID:$AWS_SECRET_ACCESS_KEY" \
    -H "x-amz-security-token: $AWS_SESSION_TOKEN" \
    -H "anthropic-workspace-id: $ANTHROPIC_AWS_WORKSPACE_ID"
```

- Is the request signed with SigV4? This command has no bearer token; the access key ID and secret go to `--user`.
- Is `AWS_REGION` set? It is used twice, in the hostname and in the `--aws-sigv4` string.
- Are the session token and workspace ID in their headers, `x-amz-security-token` and `anthropic-workspace-id`?

**On Google Cloud (Anthropic managed),** the reference command is:

```bash
curl https://claude.googleapis.com/v1/projects/$ANTHROPIC_GOOGLE_CLOUD_PROJECT/locations/global/workspaces/$ANTHROPIC_GOOGLE_CLOUD_WORKSPACE_ID/invoke/v1/deployments/$DEPLOYMENT_ID \
    -H 'anthropic-version: 2026-10-21' \
    -H 'anthropic-beta: managed-agents-2026-04-01' \
    -H "Authorization: Bearer $(gcloud auth application-default print-access-token)"
```

- Does the bearer token come from `gcloud auth application-default print-access-token`?
- Are the project and workspace ID both in the URL? This command names the workspace in the path rather than in a header.
- Does the path include `locations/global` after the project and `invoke` before `/v1/deployments/`?